**I spent ages setting up MCP servers, hooks, skills and permission rules for the Claude Code CLI. Do I need to redo all of it for Claude Desktop?**

For local sessions, no. The Code tab in Claude Desktop reads the same configuration files as the CLI:

- `CLAUDE.md` and `CLAUDE.local.md` files in your project
- MCP servers configured in `~/.claude.json` or `.mcp.json`
- Hooks and skills defined in settings
- Settings in `~/.claude.json` and `~/.claude/settings.json`

Permission rules, allowed tools, and the other settings in `settings.json` apply to Desktop sessions too. Be aware that some settings keys behave differently in the Code tab than they do in the terminal. This list describes local sessions. SSH sessions have their own handling of plugins, MCP servers, skills, and hooks.